**Fields of the `tool_use` content block**

A `tool_use` block is how a Claude Messages API response expresses a tool call. It holds the tool's `name`, a unique `id` and the structured `input`, and it arrives in a response whose `stop_reason` is `"tool_use"`. With the Python SDK:

```python
print(response.stop_reason)  # tool_use
tool_use = next(block for block in response.content if block.type == "tool_use")
print(tool_use.name)   # create_calendar_event
print(tool_use.input)
```

Given a request to schedule a sync, `claude-opus-5-6` produced an `input` containing `title`, `start`, `end` and `attendees` in Anthropic's tutorial example.